A release pipeline at a publishing house uploaded a fresh build of a manuscript-formatting plugin, and its automatic review did not finish. An editor offers to click retry in claude.ai so the build can be promoted.

That click will not reach the build. When claude.ai offers a content scan retry, it scans the plugin's waiting version or, if there is none, the served version. It cannot scan any other version, and a pipeline's new build is one such case.

Claude Platform's Plugins API has no request for a new scan either. If the plugin is organization-owned and in a `manual` marketplace, the developer uploads the same files as a new version, made as the pipeline's next build, and that version gets its own scan. If neither way is open, the developer contacts support.